A plugin's `commands/` directory is where Claude Code automatically discovers that plugin's slash commands. According to the plugin-dev plugin's command-development skill, each Markdown file becomes a command named after the file, with a label that shows the plugin, and a subdirectory adds its name to the label while the command name stays the same as the file's.

```
plugin-name/
├── commands/
│   ├── foo.md              # /foo (plugin:plugin-name)
│   ├── bar.md              # /bar (plugin:plugin-name)
│   └── utils/
│       └── helper.md       # /helper (plugin:plugin-name:utils)
└── plugin.json
```